**When an Azure key needs replacing and when it needs a tag**

Some Azure Key Vault keys can't serve as a customer-managed encryption key (CMEK) with Anthropic: those of an unsupported type, and AES keys with fewer than 256 bits. The remedy is a newly created key of a supported type, added in place of the rejected one. A different verification failure involves a key whose type is fine but whose current version lacks the right marker. That marker is the organization tag, and the current version is the one that needs it.